**Getting one bare value out of plugin frontmatter**

To use a setting in a shell comparison, a hook needs its value without the key and without enclosing double quotes. Three steps achieve that: locate the line starting with the key, cut off the key and the spaces after its colon, then drop the quotes around what remains. The plugin-settings skill (plugin-dev toolkit, anthropics/claude-plugins-official) chains these for Claude Code plugins as one `grep` and two `sed` calls. It reads from `$FRONTMATTER`, the YAML already extracted from the `.local.md` settings file, and stores the result in `VALUE`:

```bash
VALUE=$(echo "$FRONTMATTER" | grep '^field:' | sed 's/field: *//' | sed 's/^"\(.*\)"$/\1/')
```